**Q: So our team moved Claude Code over to Microsoft Foundry, and now it tells me `There's an issue with the selected model`. That's pretty vague! Is the model itself broken, or did I do something wrong?**

On Microsoft Foundry, this message can come from a naming mismatch: the model name that the Claude Code CLI sent doesn't match a deployment in your Foundry resource. Each Claude model is served through a deployment that someone on your team created and named, so find out which names exist.

Also check whether your models are pinned. Without pinning, aliases such as `sonnet` and `opus` resolve to Claude Code's built-in default for Microsoft Foundry, which may not yet be available in your account. Set or pin the model to an existing deployment's name, or create the missing deployment.